**Support thread: "Federation is configured, so why is my API key still used?"**

*Developer:* My service should authenticate to the Claude API with Workload Identity Federation, where the Anthropic SDK trades an identity provider's JWT for a short-lived token. It keeps authenticating with our old API key.

*Support:* `ANTHROPIC_API_KEY` and `ANTHROPIC_AUTH_TOKEN` win precedence over federation when either is set. Remove them. Also check that `ANTHROPIC_FEDERATION_RULE_ID`, `ANTHROPIC_ORGANIZATION_ID` and one of `ANTHROPIC_IDENTITY_TOKEN_FILE` or `ANTHROPIC_IDENTITY_TOKEN` are set. If one of the three is missing and no profile is active, the SDK reports missing credentials and skips the exchange.

*Developer:* I wrote `export ANTHROPIC_API_KEY=""`. Now authentication fails with an empty credential.

*Support:* An empty value can still win its precedence slot. Delete the variable:

```bash
unset ANTHROPIC_API_KEY
```

*Developer:* The exchange runs now but returns `401 authentication_error`. The authentication history in the Claude Console shows `match_subject_prefix`.

*Support:* Anthropic verified your JWT, but its `sub` claim fails the `subject_prefix` in the federation rule's `match` block, the part of the rule that sets which claims are accepted. Decode the JWT and compare every claim with the rule. `subject_prefix` is case-sensitive, and `audience` needs an exact element match.

*Developer:* The rule had `repo:Acme-corp/*` and my `sub` starts with `repo:acme-corp/`. Fixed, and the exchange succeeds. One Claude API request returns 403, though.

*Support:* A minted token reaches only the endpoints that its scope grants. Check the rule's `oauth_scope` against the endpoint you are calling.